**Q: Is there a list somewhere of the mistakes Claude is supposed to avoid when it helps plan what a small business should promote?**

Yes. The content-strategy skill in Anthropic's Small Business plugin, kept in the anthropics/knowledge-work-plugins GitHub repository, has a gotchas reference at `small-business/skills/content-strategy/reference/gotchas.md`. It covers seven pitfalls:

1. Confusing correlation with causation.
2. Ignoring low-velocity, high-margin products.
3. Seasonal benchmarks that don't fit the business's niche.
4. Missing the composite picture of "what's selling."
5. Not accounting for inventory constraints.
6. A QuickBooks profile that isn't set up before first use.
7. PayPal rate-limiting on repeated calls.

Each pitfall comes with a short explanation of why it matters, a bad example and a good example. The first five concern how sales data is read, and the last two concern QuickBooks and PayPal errors.